While sorting logs for an e-bike repair agent, a developer labels every "forbidden" response as a network block and files every "not found" or "bad request" response as a bug in her own script. Some of those bugs never turn up.

Her filter is too narrow. The agent runs on Claude Managed Agents (beta) in a cloud sandbox with `limited` networking, and the Claude API keeps a list of calls that fail from such sandboxes. A listed call returns a 400, 403, or 404 error. One 403 case is a Messages API call with a key from a company's second Claude organization, which the API accepts before December 14, 2026:

```text
Access restricted by network policy. Contact IT Administrator.
```

She should treat all three statuses as possible signs of the restrictions, match the error message to its call, and move affected calls out of the sandbox.